Searching replies for phrases like "I can't help" is how a Ruby-based IT helpdesk bot currently guesses that Claude turned a ticket down. The guess misfires on ordinary answers and tells the technician nothing about the reason.

The Claude API marks a declined request explicitly. In the Anthropic Ruby SDK, `message.stop_reason` is then the Symbol `:refusal`, and the response includes a structured `stop_details` object. That object has two fields: `category`, which classifies the refusal, and `explanation`. The usual pattern compares `stop_reason` with the Symbol and confirms that `stop_details` is present before reading from it.

```ruby
if message.stop_reason == :refusal && message.stop_details
  puts "Category: #{message.stop_details.category}"
  puts "Explanation: #{message.stop_details.explanation}"
end
```

The helpdesk can attach both values to the ticket and drop its phrase matching.